**Before we let production agents use a new grant, is there a checklist we ought to run?**

Yes. A workload authorization grant (beta) in self-hosted Claude Managed Agents is verified with session tests, run in this order:

1. The allowed agent, with only the vault that holds the `wag` credential.
2. The same test with no vault.
3. An agent that the authorization server doesn't know, with the same MCP server entry and vault.
4. The allowed agent, with a test vault that asks for an existing scope the agent can't have.

You then look up the last two session IDs in your servers' logs. If anything fails, fix the cause, wait 5 minutes, and repeat every step in new sessions before agents depend on the grant.